Luis runs AV systems for a conference venue and does not want to recompile his Windows Zoom client each time the login token changes. He would prefer to edit a file.

The Windows Meeting SDK example in the Zoom plugin (Anthropic's knowledge-work-plugins repository) includes `LoadJWTFromConfig`, which reads the JWT (JSON Web Token) from `config.json` using `json/json.h` and a `Json::Value`. It reports an error and returns `false` if the file is missing, fails to parse, or lacks `sdk_jwt`. Otherwise it converts the token to a wide string:

```cpp
std::string jwt_str = config["sdk_jwt"].asString();
jwt_token = std::wstring(jwt_str.begin(), jwt_str.end());
```

The sample file has three keys, all with placeholder values:

```json
{
  "sdk_jwt": "eyJhbGciOiJIUzI1NiIsInR5cCI6IkpXVCJ9...",
  "meeting_number": "1234567890",
  "passcode": "meeting_password"
}
```

Luis replaces the placeholders with his own token, meeting number and passcode, and later swaps in a new token by editing `sdk_jwt`.